**First time wiring Claude up to edit files. Before I touch any API response parsing, what groundwork should exist in my code?**

Start with plain file utilities. The first step in implementing Claude's text editor tool (`str_replace_based_edit_tool` on the Messages API) is to initialize your editor implementation, which means creating helper functions for file operations such as reading a file, writing one, and modifying existing contents. Claude only requests actions, so these helpers are what your command handler calls later when a `view`, `str_replace`, `create` or `insert` request comes in.

This is also the stage to consider backup functionality, so that you can recover from mistakes. The tool works on your local filesystem, and important files should always be backed up before you allow edits to them.